A modeller's draft forecast has several stages that each fill half a page yet barely shift the final probability. She does not want them to vanish, but she cannot afford their length.

The condense_part prompt of the Clinical Trial Forecast skill, in Anthropic's repository anthropics/life-sciences, handles this in its second cutting step. It tells Claude to merge every stage or subsection that moves the estimate by less than about 2 percentage points ("~2 pp") into one short subsection called "Stages that are not drivers".

That subsection holds 3 to 5 bullets in total. Each stage gets one sentence, which gives its value and its swing. The minor stages stay visible with their numbers while taking little room under the hard word ceiling, and the words go to the steps where the forecast's uncertainty sits.